**Q: Quick yes or no on two things for Claude Models on Google Cloud (Anthropic managed): MCP tunnels, and webhooks for Managed Agents?**

MCP tunnels are a no. Claude Models on Google Cloud (Anthropic managed) doesn't support them.

Managed Agents webhooks are neither yes nor no. Their status is unconfirmed, which means nobody had verified it in either direction. Look at the feature's documentation page and see whether it names Claude Models on Google Cloud (Anthropic managed). If there is no such page, or the page doesn't name this platform, keep treating webhooks as unconfirmed and test them there before your application depends on them. The same procedure applies to every unconfirmed feature on the platform.